**When grouped rows don't add up**

A large gap between your summed rows and the total calls for four checks in sequence. Begin with rows lacking a project or tag value, which must be in the sum. Next, resend both requests if their `data_refreshed_at` timestamps disagree. With matching timestamps, verify that no page was skipped, and if none was, repeat both requests. Gaps in the final decimal places are only rounding. The figure you reconcile against is the total: the same Usage and Cost Analytics API request sent without group-by values. Project and project tag reports are in beta.